**Respond in channels (Team plan)**

**Respond in channels** is the single Claude Tag switch that Team plan organizations normally use to turn Claude on or off in the channels of every connected Slack workspace. It's located at the top of the **General** tab at **Claude's access > Channels > Slack**. The switch has one limit: it doesn't override a workspace that was turned off on its own.